Luis runs a support desk app in which one conversation starts with a triage persona and is later handed to a billing persona. After the handover, the model and hooks changed as planned, but in some sessions the old instructions stayed in force.

His app switches the `agent` key with `applyFlagSettings()`, a `Query` method of the TypeScript Agent SDK that changes settings on a running session.

```typescript
await q.applyFlagSettings({ agent: billingAgent });
```

`billingAgent` stands for his value for that setting. The switch applies on the next turn, together with the new agent's model override, hooks and system prompt. One exception explains what Luis saw: in a session that reuses a recorded system prompt, the agent's system prompt applies only once the session is compacted.

The method works only in streaming input mode and isn't available in the Python SDK.